When a school district's spreadsheet-cleanup agent gained extra verification steps, its typical run on the Claude API went from about 15 turns to about 30. The developer expected each job to cost twice as much. The new figure was closer to four times.

Task cost in an agentic loop grows with roughly the square of the turn count. Each turn resends the whole conversation, including the system prompt, the tool definitions and all prior turns. Adding turns means more requests, and each later request also carries a longer history than the one before.

Forecasts for the agent should follow that roughly quadratic curve instead of a flat price per turn. The first remedy is prompt caching, which bills already cached input at the model's cache-read rate, a small fraction of base input that differs by model. Loop hygiene is another free win that lowers cost without lowering output quality.